**Headers for Delete a Message Batch**

The Delete a Message Batch endpoint of the Claude API (`DELETE /v1/messages/batches/{message_batch_id}`) accepts three headers in the beta API reference, and each of them is optional:

- `anthropic-version` is a string, for example `2026-10-21`.
- `anthropic-beta` is an array of AnthropicBeta values.
- `anthropic-workspace-id` is a string.

The endpoint itself removes a Message Batch, provided that the batch has finished processing.